**Trying to delete a card from my Claude subscription and it won't let me. Why?**

On Claude Pro, Max, and Ultra subscriptions purchased on the web, you remove a saved card in Settings > Billing by opening the three-dot menu (More actions) next to it and choosing "Remove". Two things block that. First, the default payment method can't be removed, so make another card the default beforehand with "Set as default" in that card's three-dot menu. Second, a card can't be removed while your subscription or an unpaid invoice is still using it. If the card is the only one you have saved, contact Anthropic's support team to have it removed.